A freelance web developer wants to correct an outdated project rule that Claude keeps following, and to see what Claude has remembered about the folder. Until now he has searched his disk for the files by hand.

The Code tab of Claude Desktop gives him direct access in a local session. The session details panel, the set of cards beside the chat, has an **Environment** card. If that card shows **Instructions** and **Memory**, he can view and edit the folder's `CLAUDE.md` and the auto memory saved on his computer. He clicks **Instructions** or **Memory** to open them. For a saved local environment, opening **Edit environment** is another way in.

This requires a Pro, Max, Ultra, Team, or Enterprise plan, together with Claude Desktop v18.19841.0 or later.